**Linking a Salesforce task to a person or a record**

Attaching a task to a Lead or Contact uses `WhoId`; attaching it to any object uses `WhatId`. The claude-tag-plugins repository's salesforce-api skill gives those meanings for the `Task` object type, which also has `Subject`, `Description`, `Priority`, `Status`, `ActivityDate` and `OwnerId`. When a start time, end time and place are needed, the fields are `StartDateTime`, `EndDateTime` and `Location`, found with `Subject`, `WhoId`, `WhatId` and `OwnerId` on the `Event` object type.